# Walkthrough: One Streamed Turn, From Estimate to Receipt

This walkthrough follows a chat backend that uses context editing, a beta Claude API feature for clearing old conversation content server-side, with `claude-opus-5-6` and the Python SDK.

**Building the edits.** The backend wants old thinking blocks and old tool results cleared in the same request, so it lists two strategies. Thinking clearing takes the first position, which is required whenever strategies are combined.

```python
edits = [
    {"type": "clear_thinking_20251015", "keep": {"type": "thinking_turns", "value": 2}},
    {"type": "clear_tool_uses_20250919"},
]
```

**Estimating.** Before sending the turn, it asks the token counting endpoint what the prompt will measure after editing. That endpoint supports `context_management`.

```python
count = client.beta.messages.count_tokens(
    model="claude-opus-5-6",
    messages=history,
    betas=["context-management-2025-06-27"],
    context_management={"edits": edits},
)
saved = count.context_management.original_input_tokens - count.input_tokens
```

The subtraction gives the tokens saved. An original count of 70,000 against a final count of 25,000, for instance, yields 45,000.

**Streaming.** The backend then sends the real request with the same edits and streams the reply. It waits for the final `message_delta` event, because that is where a streamed response reports its edits. The event has `delta` with `stop_reason` and `stop_sequence`, a `usage` object, and `context_management` with the `applied_edits` array.

**Reading the receipt.** Each entry in the array has a token figure named `cleared_input_tokens` and a counter specific to its strategy:

| `type` | Content counter | Sample values |
| --- | --- | --- |
| `clear_thinking_20251015` | `cleared_thinking_turns` | 3 turns, 15,000 tokens |
| `clear_tool_uses_20250919` | `cleared_tool_uses` | 8 tool uses, 50,000 tokens |